The Browser Toolset Quickstart (anthropics/claude-quickstarts) is started with a task on the command line:

```bash
python run.py "Open example.com and tell me the heading"          # Python
npm run start -- "Open example.com and tell me the heading"       # TypeScript
```

It prints each of the model's messages as it arrives: first its tool calls, then its final answer. The whole command line is treated as the task. `run.ts` reads no options, so even `--help` is sent to the model, whereas `run.py` answers `--help` itself.